**Q: When I list review cases in Anthropic's beta Compliance API, I only get the open ones by default, right?**

No. List Review Cases returns both open and closed cases unless you set the `status` parameter. A plain call to the endpoint therefore includes cases that have already been closed alongside those still open:

```
GET /v1/compliance/review/cases
```

The scope is worth knowing too. This Claude Platform endpoint lists the review cases of every organization that your API key can reach, so a key that reaches several organizations gets cases from all of them. By default the results are ordered newest first.